Resuming a local session transcript download more than 24 hours after its first page produces 400 Bad Request. Start over with no `page` parameter, and expect the new pass to reflect the retention boundary as it stands now. A 400 also results from switching to another session or changing `order` while reusing a cursor, which counts as invalid. Both errors on the Compliance API's local session messages endpoint, used by Claude Enterprise organizations for sessions on users' machines, come from the limits on page cursors.